**Q: Claude wrote half an answer, ran some server tools, and then refused. Does the fallback model really have to redo everything?**

Not if the refusal allows continuation. With fallback credit, the beta Messages API feature enabled by `fallback-credit-2026-07-01` on both requests, check `stop_details.fallback_has_prefill_claim`. A value of `true` means you can take the refused response's `content` and append it to `messages` as a single final assistant message.

Send that retry with the refusal's token in `fallback_credit_token`. The fallback model resumes at the point where the partial answer ended, and server tools that have already executed aren't run again. Before appending, drop tool calls that lack a result and trim trailing whitespace. If server tools ran and the flag is `true`, the token works only when you continue the response this way.